A guitar shop's developer has finished a tool server that looks up string stock, and he wants Claude talking to it in place of the hello demo he tested last week.

That demo was the MCP tunnels quickstart for Claude Platform (research preview), a Docker Compose stack that exposes a private MCP server to Claude. Swapping in his own server takes three steps, in this order:

1. Add the server to `docker-compose.yaml`, or run it on the same Docker network.
2. Add a route for it in `config/mcp-proxy.yaml`. A route pairs a subdomain with a target; his service name and port here are his own choices:

```yaml
routes:
  echo: http://hello-mcp:9000
  strings: http://strings-mcp:9000
```

3. Restart the proxy:

```bash
docker compose restart mcp-proxy
```

This quickstart stack is aimed at local testing; production uses Deploy with Helm or Deploy with Docker Compose.